The proxy in an MCP tunnel on Claude Platform, a research preview feature for reaching private MCP servers, needs four kinds of settings in the quickstart deployment. It listens on port 8080 through `listen_addr: ":8080"`. It learns the tunnel's domain from `tunnel_domain`. Its server certificate and key come from `tls.cert_file: /data/tls.crt` and `tls.key_file: /data/tls.key`. Its single upstream, the sample MCP server, appears under `routes` as `echo: http://hello-mcp:9000`. All four live in one YAML file, `config/mcp-proxy.yaml`.